Which Bedrock option carries adaptive thinking for Claude Opus 5.6 or Claude Sonnet 5.6? Those versions are listed for Amazon Bedrock (bedrock-runtime), where the Messages API offers this mode of Claude choosing its own reasoning amount. The same platform also lists Claude Opus 4.6, 4.7, 4.8, 5 and 5.5; Claude Sonnet 4.6, 5 and 5.5; Claude Fable 5, 5.1 and 5.2; Claude Haiku 5.5; and two Mythos versions, Claude Mythos 5.1 and 5.2.